**Don't all Admin API keys from Claude Console come with `read:compliance_activities`? I assumed the scope was automatic.**

It isn't. A Console Admin API key, which an organization admin creates in Claude Console, is the key type for reading the Compliance API's Activity Feed, but the scope depends on timing. The key carries `read:compliance_activities` only when the admin creates it while the Compliance API is enabled for the organization.

So the sequence is:

1. Confirm the Compliance API is enabled for the organization.
2. Have an organization admin create the Admin API key in Claude Console.

A key generated before enablement, or during a stretch when the Compliance API was off, lacks the scope. In that case, create a new key while the Compliance API is on.